"No attestation activity was stored this morning" is a poor alert condition for Security posture monitoring on Claude Platform. Silence is ambiguous, because the Compliance API Activity Feed may deliver the activity later, and some changes are not recorded by the feed at all. For that reason, write each rule in your SIEM (security information and event management system) to match something you actually hold, such as an `org_security_control_attestation_updated` activity with a particular `status` or `action`.